**Valid pair: the check on an agent's two models**

A valid pair, in Claude Managed Agents (beta), is a permitted combination of an agent's own model and the model of its advisor, a second model that the agent consults. An update has to leave the agent with such a combination, or the API returns a 400 error. When the new agent model doesn't pair with the current advisor, the update goes through only if it also switches the advisor to a model that does pair with the new one.